# Lab exercise: from Slack's IDs to a Claude Tag channel update

This lab uses the Anthropic Python SDK and the Claude Tag API, a beta API for Claude Enterprise organizations only. Put an Enterprise Admin API key in `ANTHROPIC_API_KEY` before you begin.

**Goal:** switch Claude off in the channel that Slack identifies as `C05HJKL6MNP`, in workspace `T01ABCD2EFG`.

## Part 1: translate the IDs

Updates address a channel by its Claude Tag ID, which begins with `slch_`. Filter the channel list by Slack's own IDs to get it, and store the result.

```python
import anthropic

client = anthropic.Anthropic()

page = client.beta.organization.claude_tag.slack_channels.list(
    slack_workspace_id="T01ABCD2EFG",
    slack_channel_id="C05HJKL6MNP",
)

for channel in page.data:
    print(channel.id)
```

*Checkpoint:* if nothing prints, the list is empty. Set up the channel so that it receives an ID. If you're in a Slack Enterprise Grid, look for the channel under the Grid's ID first.

## Part 2: change one setting

```python
channel = client.beta.organization.claude_tag.slack_channels.update(
    "slch_011CZkZmRt4vNq8sHbYw2KdX",
    settings={"enabled": False},
)

print(channel.settings.enabled)
```

Substitute the ID from Part 1. In C# and Go, the field is named `Enabled`.

## Questions

1. *What happened to the channel's instructions?* Nothing. Only `enabled` was sent, so every other setting kept its value.
2. *The workspace stores a guest policy (the rule for what Claude does while a Slack guest is present), and the channel inherits it. Is it in the response?* No. The update returns the channel with the settings that it stores, and it omits those inherited from the workspace or the organization's defaults.